**Troubleshooting: an employee can't open an existing Claude account after SSO was enabled**

*Symptom.* Your company turned on single sign-on (SSO) for its Claude organization. An employee who has a Pro account associated with the company's verified domain reports that the account no longer opens and asks whether it was deleted.

*First check.* Find out whether the employee was added to your SSO application. Users who were added keep their existing Free, Pro, Team, Max or Ultra accounts and switch to them from the profile icon with their initials in the bottom left corner. The remaining checks apply to users who were not added.

*Second check.* Look at the "Require SSO for Claude" setting.

- If it isn't enabled, the employee can still get in. Tell them to use the "Continue with email" option.
- If it is enabled, the lockout is expected behavior. A user outside the SSO application can't log in via SSO, so the existing account is out of reach.

*Answering the deletion question.* Enabling "Require SSO for Claude" does not delete these accounts. The employee's Pro account remains in existence and is only inaccessible.

*Reviewing other accounts on the domain.* To see the existing Claude and Claude Console accounts associated with your verified domains, go to claude.ai/admin-settings/organization, which is the Organization and access section in Claude, and click "Domain memberships" under Domains. You can review the information there or download it as CSV or JSON.